Deadline triage is a step of the `/demand-received` skill in the litigation-legal plugin of Anthropic's claude-for-legal repository. It sorts the dates around an inbound demand letter into three kinds. The sender's stated deadline is noted but does not bind the recipient. The internal deadline is when the company must decide, often the stated deadline minus 5 business days to draft and approve. Legal deadlines cover statutes of limitations, contractual cure periods and procedural requirements. Claude is told to flag any legal deadlines that are tight and to calendar them.